**Refused MCP responses: what the model reads**

A refused MCP response, in self-hosted Claude Managed Agents, is a reply from a Model Context Protocol (MCP) server that is bigger than 8 MiB. MCP servers supply the tools that agents use in other systems. After your self-hosted server refuses such a reply, the model reads an error in place of the tool's result. It does not get a shortened version of the output in this case. Shortening is a separate behavior for long results that stay within 8 MiB.